Before any events can be read in the shortest Claude Managed Agents program, three earlier steps come first. The agent leads, the environment follows, the session is third, and the stream closes the sequence. Later maintenance of the agent relies on update, list-versions and archive, which join create as its operations. Tracking the session means following its status transitions, which include the idle and terminated statuses.